**Q: Private plugin repo on our GitHub Enterprise host. Can a marketplace synced to claude.ai reference it?**

Yes, with one condition. On a Team or Enterprise plan, organization sync (the claude.ai feature that distributes plugins from a marketplace repository through **Organization settings**) accepts a private plugin source on your organization's GitHub Enterprise host when the GitHub Enterprise App is installed on that repository.

Check the installation on the repository that holds the plugin, since that's the one the rule applies to. The entry in `.claude-plugin/marketplace.json` must still use an accepted source form: type `github`, `url`, or `git-subdir`, or a relative path starting with `./`. The GitHub Enterprise App is distinct from the Claude GitHub App, which organization sync uses for github.com.